**Worked example: choosing paths for a report job in Claude Managed Agents**

A developer wants an agent in Claude Managed Agents (beta), running in a cloud sandbox, to correct a sales spreadsheet using a lookup table. Both inputs are uploaded through the Files API first, and the resulting IDs are attached as `file` resources when the session is created. The code uses the TypeScript SDK:

```ts
const sales = await client.beta.files.upload({
  file: fs.createReadStream("sales.csv"),
});
const lookup = await client.beta.files.upload({
  file: fs.createReadStream("lookup.csv"),
});

const session = await client.beta.sessions.create({
  agent: agent.id,
  environment_id: envId,
  resources: [
    { type: "file", file_id: sales.id, mount_path: "/reports/sales.csv" },
    { type: "file", file_id: lookup.id }
  ],
});
```

Where does each file end up? The first has an absolute `mount_path`, which the platform resolves beneath `/mnt/session/uploads/`, giving `/mnt/session/uploads/reports/sales.csv`. Nobody has to create `reports` in advance, because missing parent directories are made automatically. The second resource omits the optional `mount_path`, so its location is `/mnt/session/uploads/<file_id>`, with the value of `lookup.id` as the name.

The agent starts in `/workspace` by default, so the prompt gives complete paths:

```ts
const prompt =
  `Correct /mnt/session/uploads/reports/sales.csv using the table at ` +
  `/mnt/session/uploads/${lookup.id}. ` +
  `Save the result as /mnt/session/outputs/sales-corrected.csv.`;
```

The last sentence of that prompt handles a constraint: mounted inputs are read-only, so an in-place edit of `sales.csv` is impossible and the corrected data needs a new path. Choosing `/mnt/session/outputs/` for it means the Files API captures the result for later download.